**Our two teams are split: one uses Amazon Bedrock, the other uses bedrock-runtime. We'd love to standardize on a single Mythos model that can continue paused responses for both. Possible?**

Yes, choose Claude Mythos 5.1. It is the only Claude Mythos model that both Amazon Bedrock and Amazon Bedrock (bedrock-runtime) list for Resumable Messages, the beta that lets one assistant turn run across several requests. Claude Mythos 5 appears only on Amazon Bedrock's list of the two, and Claude Mythos 5.2 only on bedrock-runtime's.

The bedrock-runtime team has to call InvokeModel, since the feature doesn't work through Converse. Neither team can use it in AWS GovCloud, which both offerings exclude.